**Q: I saved my bot's URL and Zoom sent my server something with a `plainToken` in it. What is it, and what do I send back?**

A: That is the `endpoint.url_validation` event, which Zoom sends when you configure or change a Team Chat bot's Bot Endpoint URL, to verify that you control it. Respond with JSON containing the same `plainToken` and an `encryptedToken`, the HMAC-SHA256 hex digest of `plainToken` computed with your secret token. The Team Chat webhook guide in the Zoom plugin (a partner-built Claude plugin in anthropics/knowledge-work-plugins) reads the secret from `ZOOM_VERIFICATION_TOKEN` and replies with HTTP 200:

```javascript
function handleUrlValidation(req, res) {
  const { plainToken } = req.body.payload;

  const encryptedToken = crypto
    .createHmac('sha256', process.env.ZOOM_VERIFICATION_TOKEN)
    .update(plainToken)
    .digest('hex');

  return res.status(200).json({
    plainToken,
    encryptedToken
  });
}
```